A freelance developer has been asked by three clients whether an AI model could handle their particular jobs, and she wants worked material on individual tasks before she quotes a price. She needs to know where a task applies, how to phrase the prompts, and how to tell whether the results are good.

Anthropic's Claude Cookbooks address this in the `capabilities` directory of the GitHub repository anthropics/claude-cookbooks. Its README describes the directory as a collection of guides that showcase specific capabilities where Claude excels. Each guide takes one capability and explores it in depth from three angles: potential use cases, prompt engineering techniques to optimize results, and approaches for evaluating Claude's performance. Those three angles match her three questions, so she can pick the guide closest to each client's job and read it for use cases, prompting and evaluation in turn.